A garden-design app uses an agent that drafts planting plans and checks tricky choices with a second model. The developer submits an update that swaps in a newer main model, and the request comes back with a 400 error even though the model ID is correct.

In Claude Managed Agents (beta), that second model is the agent's advisor, a model that the agent consults. Once an update is applied, the agent's model and the advisor's model have to form a valid pair. The API rejects an update that would leave them mismatched and returns a 400 error.

When the existing advisor doesn't pair with the new model, the developer picks an advisor model that does and sends both changes together in one update. The advisor setting lives in the agent's `multiagent` block, and the block's type determines how much of the block the update has to include.